You can see the workspace in the Claude Console, yet your Claude API request comes back with a 404. Consider access before assuming the ID is wrong. Your Developer API key might be limited to some other workspace. If it is scoped to the organization instead, its owner might lack access to this one. Both cases, like a truly nonexistent workspace, return `not_found_error` with ``Workspace `<uuid>` not found.`` The identifier in that text is the UUID, so it won't look like the `wrkspc_` value from your `anthropic-workspace-id` header.